**The display modes `inline` and `fullscreen`**

`inline` and `fullscreen` are the display modes that Claude reports for an MCP App view, which is one rendered instance of the app's UI. On the web and in Claude Desktop, `inline` means that the view is in the conversation. The value `fullscreen` covers two placements: the side panel next to the conversation, and full screen, where the view fills the chat area. The mode alone therefore doesn't reveal which of those two places holds the view.